Before each class, a high school English teacher wants to print handouts without first deleting notes meant only for himself. He also wants one place to see how all his groups will move through the lesson.

Rule R1, on output structure, in the English language arts (ELA) reference of Anthropic's `k12-lesson-differentiation` skill fits both needs. It reads: "1 cohesive teacher-facing differentiation plan + 3 pure student-ready materials. NEVER 3 hybrid per-level lesson plans."

That makes four items. The teacher plan covers all levels in one document. The three student materials, one per tier, are student-only and contain no teacher notes, look-fors or rationale.

The rule also names what to avoid. The hybrid pattern, three per-level documents that each mix teacher notes and student tasks, is described as a specific failure mode.